**macOS allow entries that are also path names in srt**

On macOS, an allow entry in Anthropic Sandbox Runtime (srt) that is also the name of a path allows everything beneath that path, as any name does, whereas its pattern reading allows only what it matches. Under the setting below, a command can create a folder named `*` in `/work`, or rename one to that, and from the next command on write everything in it. Under `allowRead` the same step lets it read everything in the folder, whatever a `denyRead` pattern covers there.

```json
"allowWrite": ["/work/*"]
```